# Interview Prep: Four Questions on How Claude Sonnet 4.6 Thinks and What It Knows

**"Explain adaptive thinking and extended thinking."**
A strong answer separates who sets the amount of thinking. With adaptive thinking the model judges how much to think, and the developer steers it through the effort parameter. Extended thinking is the manual mode from earlier models, controlled by `budget_tokens`. On Claude Sonnet 4.6 adaptive thinking is supported and extended thinking is deprecated.

**"A request to the Claude API omits effort. What applies?"**
The model's default effort applies, and it varies by model. Claude Sonnet 4.6 and Claude Fable 5.2 default to `high`. Claude Opus 5.6, Claude Sonnet 5.6 and Claude Haiku 5.5 default to `medium`. A good candidate adds that a model listed without any default effort value does not support the parameter at all.

**"We swap Claude Sonnet 4.6 for Claude Sonnet 5.6 and touch nothing else. Name two differences."**
First, unset effort moves from `high` to `medium` on the Claude API. Second, Claude Sonnet 5.6 has adaptive thinking always on, whereas Claude Sonnet 4.6 is listed as "Adaptive (extended deprecated)" without the always-on label.

**"How recent is the knowledge of Claude Sonnet 4.6?"**
The trap is that there are two dates. The training data cutoff is January 2026. The reliable knowledge cutoff, meaning the date through which the model's knowledge is most extensive and dependable, is earlier: August 2025. All four models in the current lineup have later reliable cutoffs. Claude Fable 5.2 and Claude Haiku 5.5 reach June 2026, while Claude Opus 5.6 and Claude Sonnet 5.6 reach October 2026.